So that an analysis can be reopened later, four research tools in one Claude trademark plugin save their output to the user's account. They cover prosecution history analysis, Trademark Trial and Appeal Board (TTAB) proceeding analysis, Office Action research and TTAB pleading research. All remaining tools are read-only, and nothing is filed, edited, deleted or paid for. The plugin is GleanMark, and the analyses are stored in the user's GleanMark account.